Before her first meeting, a sales director named Priya scrolls through her inbox, calendar and team chat while trying to get dressed. She would rather ask aloud what came in overnight and what is scheduled.

Claude's voice mode, a beta feature for spoken conversations on all plans, can do this. During a voice conversation, Claude can use web search and the tools that the user has connected, such as Gmail, Google Calendar, Google Docs, and Slack. With those connected, Priya starts voice mode and asks Claude to catch her up on email, check her calendar or summarize a thread.

Connected tools work as they do in text chat and follow her plan's rules: the Free plan allows one connected tool, and paid plans allow more. Not every result can be shown on screen in voice mode, and using several tools at once can add a short delay.